A front-end engineer has installed the TypeScript version of a demo where Claude browses the web, and by habit he plans to add a help flag to see which options exist. In the Browser Toolset Quickstart (anthropics/claude-quickstarts), that flag would be sent to the model, because the whole command line is the task. The script `run.ts` reads no options, so even `--help` goes to the model. The Python script `run.py` differs on this point and answers `--help` itself.

To give the model a task, he writes it after the command:

```bash
python run.py "Open example.com and tell me the heading"          # Python
npm run start -- "Open example.com and tell me the heading"       # TypeScript
```

The script prints each of the model's messages as it arrives: first the tool calls, then the final answer.